A proposal deck should rest on what the client actually said and asked for. When the discovery call notes, the client's request for proposal (RFP), a competitive analysis and earlier proposals are stored in Google Drive, Claude can locate them and build the slides from them. The step that makes this possible is turning on Claude's Google Drive integration before asking for the deck.